**Worked example: a Shopify store with visitors but few orders**

Suppose a merchant's Shopify store is not converting, and the merchant is tempted to offer a coupon. Shopify Sales & CRO Skills - Automations.app, a plugin in the Claude marketplace, is built to audit a store URL, locate where shoppers drop off and identify what to fix first. Three of its skills, as the listing describes them, fit this case. The order below is illustrative.

**Step 1: Diagnose.** The merchant supplies the store's URL and aggregate funnel data, meaning totals for the steps that shoppers pass through. The `shopify-conversion-funnel-diagnostics` skill uses these inputs to find the step losing sales. It also distinguishes tracking issues and recommends a measured fix.

**Step 2: Check the offer's arithmetic.** Before choosing the coupon, the merchant turns to `shopify-discount-profit-calculator`. This skill calculates break-even conversion and contribution profit for four kinds of option: percentage coupons, free shipping thresholds, bundles, or no offer at all. It compares expected orders and checks discount stacking, the case where discounts combine.

**Step 3: Design a test.** With a concrete observation from the storefront URL in hand, the merchant uses `shopify-cro-experiments`. That skill converts the observation into a measurable conversion rate optimization (CRO) experiment. Its listed areas include product pages, collections, offers, signup and cart recovery, so either an offer or a product-page change falls within its range.